**Ten minutes and five minutes: what each number limits in Python**

Ten minutes and five minutes are the two default waiting limits that a Python application meets when calling the Claude API through Anthropic's SDK. The longer one ends a non-streaming request. The shorter one concerns streaming, and it fails a stream that has begun but then delivers nothing for that long, so it measures a gap in data. A developer who needs different values sets the `timeout` option, which the Anthropic Python SDK accepts on the client and through `with_options()`.